An app that needs calls, recordings, voicemails, SMS and faxes across a whole Zoom Phone account will not find those APIs under the `phone:read` permission. Get account's call history, Get account's call logs, List call logs, Get recording by call ID, Get call recordings, Get account voicemails, Get account's fax logs and Get account's SMS sessions are missing from that list. The partner-built Zoom plugin's Classic OAuth Scopes reference, in anthropics/knowledge-work-plugins, associates them with the OAuth scope `phone:read:admin`.